# Troubleshooting: Claude API Calls and the Playground Stopped Working

**Applies to:** Claude Console organizations that pay with prepaid usage credits, meaning credits bought in advance and drawn down by usage.

**Symptom:** Your application can no longer call the Claude API, and the playground in the Claude Console is unusable as well.

**Cause to check:** The organization may have run out of credits. With no credits left, both API calls and the playground are blocked until more are added. Look at the available balance on the Billing page, platform.claude.com/spending/billing.

**Fix: add credits.** Someone with an Admin or Billing role logs in to the Console, goes to the Billing page, clicks "Buy credits," enters an amount and confirms. The purchase is available immediately. A developer who holds neither role should ask a colleague who has one to make the purchase.

**If the card on file has to be replaced:** This task calls for the same Admin or Billing role.

1. On the Billing page, click the pencil icon beside the current payment method.
2. Type the new card details into the "Update payment method" modal.
3. Click "Update."

**Prevention:** Enable auto-reload from the Credit balance section of the Billing page. You choose a threshold, and whenever the credit balance falls below it, the Console purchases additional credits automatically. If the balance is already at or below the threshold when you enable it, you are charged right away to reach the target balance you set, plus applicable taxes.